`valid` and `total_plugin_count` are fields of the plugin marketplace validation report (`type: "plugin_marketplace_validation_report"`) that Validate Plugin Marketplace Archive returns in the Plugins API for Claude Enterprise organizations. The boolean `valid` is true when `marketplace.json` is well-formed and no plugin would be skipped by a synchronization; warnings never make it false. The number `total_plugin_count` tells how many plugins `marketplace.json` declares, and it is 0 when that file could not be read.